**A second booking that a fixed two-request program cannot make**

Picture a calendar assistant on the Claude API whose code is written as request, tool call, follow-up request, and nothing more. If `claude-opus-5-6` books one event, looks at the confirmation and then asks to book a further event, the program has no step left that would run the new call. It was written for exactly one tool call, while real work frequently takes several. Repeating the run-tool-and-return-result cycle for as long as `stop_reason` is `"tool_use"` removes the limit. That repeating cycle is the agentic loop.